**A RAG prompt pattern for Claude**

The retrieval-augmented generation (RAG) prompt pattern shown in the Claude Academy course on Claude with Google Cloud's Vertex AI gives Claude an instruction, a tagged question and a tagged chunk of retrieved document text. Inside `<report>`, the chunk keeps both its heading and its body text. The complete example reads:

```
Answer the user's question about the financial document.

<user_question>
How many bugs did engineers fix this year?
</user_question>

<report>
## Section 2: Software Engineering
This division dedicated significant effort to studying various infection vectors in our distributed systems
</report>
```